Someone looking for currently open technology roles can search for them inside a Claude conversation by way of a Claude Marketplace listing. The jobs come from a database of active tech positions, and the search is conversational, driven by AI. The listing that provides this access is Dice, and its page sits at claude.com/marketplace/plugins/dice.